The LogMeIn Resolve connector for Claude, which links Claude to the Resolve endpoint management platform, acts on behalf of the signed-in technician and stays within that user's existing Resolve permissions. Its Claude marketplace listing separates two kinds of action: read actions never change data, while creates, updates and session actions are for the user to approve.